A developer moves a Claude Managed Agents (beta) agent off the `coordinator` type and notices that an earlier session hasn't picked up the new configuration. That is expected, since existing sessions are left unchanged by the update. Creating a fresh session once the update is done is what puts the agent's new `multiagent` block, now of type `multiagent_20261001`, to use.